# Usage telemetry through Claude apps gateway

An organization that routes Claude Code through Claude apps gateway can obtain usage metrics for each developer without setting up OpenTelemetry (OTEL) on any individual machine. Three components divide the work: the CLI, the gateway, and a collector.

**The CLI produces the data.** Claude Code emits metrics, logs, and opt-in traces in OTLP, the OpenTelemetry protocol. When a session is signed in through `/login`, the CLI attaches three attributes from the authenticated identity provider (IdP) identity to every export: `user.id`, `user.email`, and `user.groups`. These attributes are what let usage roll up by developer.

**The gateway relays it.** Claude apps gateway acts as an authenticated OTLP relay. An administrator sets `telemetry.forward_to` and `listen.public_url` together. The gateway then pushes the OTEL exporter settings out to connected clients, which replaces per-machine configuration, and passes their OTLP traffic verbatim to each listed destination. A destination gets only metrics by default; logs and traces reach it only after further `telemetry` configuration. Until `telemetry.forward_to` is configured, client telemetry is off.

**The collector decides where it goes.** The gateway keeps nothing. It performs no buffering, no aggregation, and no storage of telemetry, so the final location of the data depends wholly on the exporter configuration of the receiving collector. On AWS, one option is the AWS Distro for OpenTelemetry (ADOT) collector, which can export to Amazon CloudWatch, Amazon Managed Service for Prometheus, or any OTLP backend. A team looking for its usage numbers therefore looks in the backend that the collector exports to, since the gateway holds no copy.